The Medidata connector, which links Claude to data on Medidata's clinical trial platform, is connected by an individual Claude user from the user's own settings. The procedure has four steps:

1. Navigate to Settings > Connectors.
2. Find "Medidata".
3. Click "Connect".
4. Follow the authentication instructions.